**Q: The markdown body of my plugin's `.local.md` settings file has a `---` separator in it. I believe the usual awk extraction still picks up the text after that line. True?**

True, according to the plugin-settings parsing guide in the plugin-dev toolkit (anthropics/claude-plugins-official). The body is the markdown that follows the YAML frontmatter in `.claude/plugin-name.local.md`, and the guide extracts it like this:

```bash
BODY=$(awk '/^---$/{i++; next} i>=2' "$FILE")
```

The pattern `/^---$/` matches `---` lines, `{i++; next}` increments a counter and skips that line, and `i>=2` prints the lines after the second marker. The guide says this handles a `---` in the body correctly, because only the first two markers delimit the frontmatter. Its example body has a separator followed by "More content after the separator."